Scanning reply text for words like "sorry" and "can't" was how Ingrid's home-brewing advice site guessed whether Claude had turned a question down. The guess misfired whenever an ordinary answer happened to apologize, and she had no plan for the questions that really were turned down.

Claude Platform's refusals and fallback feature gives her an exact signal. A request that the model declines comes back with `stop_reason: "refusal"`, so the check becomes a field comparison instead of a text search. With the Python SDK:

```python
client = anthropic.Anthropic()

response = client.messages.create(
    model="claude-haiku-5-5",
    max_tokens=1024,
    messages=[{"role": "user", "content": "Why did my cider stop fermenting?"}],
)
declined = response.stop_reason == "refusal"
```

When `declined` is true, the question still has somewhere to go: another model can usually answer the same request. "Usually" is the operative word, so Ingrid checks `stop_reason` on the second response as well.